**How to write `allowedWorkspaceFolders` entries for Claude Desktop on 3P**

The managed-configuration setting `allowedWorkspaceFolders` lists the roots inside which users of Claude Desktop on third-party (3P) may attach workspace folders, the folders that the agent works in.

1. **Choose a form for each entry.** An entry is either a plain path string or an object. The object takes `path`, `mode`, and `isDefaultSelected`. Only `path` is required, and it covers subfolders.

2. **Write paths that work for every user.** Start a path with `~` to mean the user's home directory. One profile containing `~/Documents/Claude` then gives each person in the fleet their own root. A path may also use an environment-variable token from a fixed set, such as `%OneDrive%` or `%USERNAME%`. Stay within that set: an entry with any other `%VAR%` adds no folder, and neither does an entry whose variable is unset on the device.

3. **Set the mode where the default doesn't fit.** `mode` is `rw` unless you set it to `ro`. This value gives users a working folder of their own, plus a shared reference folder to consult without changing it:

```json
[{"path": "~/Documents/Claude"}, {"path": "/Volumes/Shared/Reference", "mode": "ro"}]
```

   In local Code sessions, `ro` binds Claude's file tools but not shell commands.

4. **Preselect a folder if users nearly always need it.** With `isDefaultSelected` set to `true`, the folder is already selected on the new-task page and the trust prompt is skipped. Users remain free to remove it.

```json
{"path": "~/Documents/Claude", "isDefaultSelected": true}
```